**Reviewing a pull request that "removes workflows" by deleting the `workflows` key from our agent config. Approve it?**

Request a change, because deleting the key leaves the feature on. In Claude Managed Agents (beta), dynamic workflows, which let an agent start background runs of many agents, are enabled by default on the `multiagent_20261001` type. A block with no `workflows` member therefore behaves like one with `{"type": "enabled"}`. The only way to switch them off is to say so explicitly, as in this Python dict:

```python
multiagent = {
    "type": "multiagent_20261001",
    "subagents": {"type": "enabled", "predefined_agents": [reviewer.id]},
    "workflows": {"type": "disabled"},
}
```

The distinction matters if the change was meant to cut spending, since every agent in a workflow run uses tokens.